"Your organization's help contact" is the label under which members of a Claude Team or Enterprise organization find the internal help contact in Settings > Account. It displays the contact's email address, plus a name if a Primary Owner or Owner added one. The Primary Owner doesn't see it on their own account page, and the Claude mobile apps don't show it.